For a task that demands a lot of intelligence from Claude Opus 4.8, spending more tokens may improve results, though not in every use case. The level to test is `max` on the effort parameter, which controls the tradeoff between capability and token spend. During that test, watch for overthinking, which sometimes occurs at `max`, and check whether the added token usage is still buying better performance or has hit diminishing returns.